**Uninstalling the Slack app from one workspace and reinstalling it is harmless for Claude Tag history, I assume?**

No. Uninstalling the Slack app from a workspace deletes Claude Tag session transcripts from the Compliance API, and a deleted transcript can't be recovered through that API. It is one of four events with this effect:

1. The channel is removed from Claude Tag (apart from what a channel removal leaves).
2. The channel is deleted in Slack.
3. The Slack workspace or Enterprise Grid is disconnected.
4. The Slack app is uninstalled from a workspace.

A similar-sounding action is not on the list: removing the organization-wide installation from an Enterprise Grid does not delete the transcripts. Claude Tag sessions come from the remote session endpoints, which only Claude Enterprise organizations can use, and they have no default retention period.